# Revoking an API key in the Claude API

An organization that uses the Claude API sometimes needs to end a key's life completely. The operation for this is Revoke API Key, which the Claude API reference lists among its beta organization endpoints:

```
POST /v1/organizations/api_keys/{api_key_id}/revoke
```

Revocation is permanent. The call turns the key off for good, and it can't be undone, so it suits a key that will never be needed again and is the wrong tool for a temporary pause.

Two things follow from a revocation. The key's `status` field changes to `archived`, and the API refuses any request that presents the key. An application still configured with the revoked key therefore has its calls rejected.

On success the endpoint returns a `BetaAPIKey` object, a record that describes the key. The example 200 response contains eleven top-level fields:

| Field | Example value or shape |
|---|---|
| `id` | `"apikey_01BcDeFgHjKmNpQrStUvWxYz"` |
| `created_at` | `"2024-10-30T23:58:27.427722Z"` |
| `created_by` | nested object |
| `expires_at` | `"2024-10-30T23:58:27.427722Z"` |
| `key_type` | `"user"` |
| `name` | `"Developer Key"` |
| `partial_key_hint` | `"sk-ant-api03-R2D...igAA"` |
| `principal` | nested object |
| `scope` | nested object |
| `status` | `"active"` |
| `type` | `"api_key"` |

The `status` value deserves care. Although the example body shows `"active"`, the documented result of revoking a key is `archived`, and that is the state to expect for a key that has been revoked. The `type` field, set to `"api_key"`, labels what kind of object the response is.